Noor maintains an internal research assistant for a small consulting team, and her colleagues keep handing it PDFs: some to pull tables from, some to stitch together, some with form fields to fill in. She wants a single set of instructions that Claude can use for all of that.

The research-agent demo in Anthropic's GitHub repository anthropics/claude-agent-sdk-demos includes such a skill. It is named `pdf` and lives at `research-agent/.claude/skills/pdf/SKILL.md`. Its description calls it a comprehensive PDF manipulation toolkit for extracting text and tables, creating new PDFs, merging and splitting documents, and handling forms. The same description says when it applies: when Claude needs to fill in a PDF form, or programmatically process, generate or analyze PDF documents at scale.

Before she reuses it, Noor should check the license. The skill is marked proprietary, and its complete terms are in LICENSE.txt.